**Debugging a Claude structured outputs request, I spotted `{minimum: 100}` sitting in a field's description. I never typed that. Bug?**

That text is expected. Your SDK helper put it there while transforming the schema. `minimum` is a constraint that structured outputs don't support, so a field you declared with `minimum: 100` goes out as a plain integer, and the helper adds `{minimum: 100}` to the description of that same field.

Claude therefore receives a simplified schema in which the limit appears as description text and no longer as a schema constraint. If your helper validates responses, the `minimum: 100` check still runs afterward in your code. Most Claude SDK helpers behave this way; the Java SDK does not transform schemas and rejects unsupported constraints through local validation.